Adding thinking block clearing to a request that already clears tool results calls for an insertion at the front of the list, not an append at the end. The Claude API's context editing beta reads its strategies from the `edits` array inside `context_management`, and with multiple strategies that array has a required order. An existing `clear_tool_uses_20250919` entry moves down, because the first slot must hold `clear_thinking_20251015`.